The score that comes out of an eval, a test for comparing models such as Claude models on a task, is built up from input-and-answer pairs. Every model gets the same prompt and runs it on all of the inputs, and then each pair is graded. Claude Academy's Introduction to Evals course calls such a pair, an input joined with the answer expected for it, a case.